**Q: Can you show me the sample legal hold notice from Anthropic's `/legal-response` skill? And how are the blanks marked?**

The example in the `/legal-response` skill of Anthropic's Legal Productivity Plugin is marked as a privileged attorney-client communication. It tells the custodian, a person who needs to preserve material, to preserve related documents and electronically stored information (ESI) effective immediately, and it asks for acknowledgment by a deadline. Variables use double braces, as with `{{requester_name}}` and `{{response_deadline}}` in the skill's data subject request example.

```
Subject: LEGAL HOLD NOTICE - {{matter_name}} - Action Required

PRIVILEGED AND CONFIDENTIAL
ATTORNEY-CLIENT COMMUNICATION

Dear {{custodian_name}},

You are receiving this notice because you may possess documents, communications, or data relevant to the matter referenced above.

PRESERVATION OBLIGATION:
Effective immediately, you must preserve all documents and electronically stored information (ESI) related to:
- Subject matter: {{hold_scope}}
- Date range: {{start_date}} to present
- Document types: {{document_types}}

DO NOT delete, destroy, modify, or discard any potentially relevant materials.

[Specific instructions for systems, email, chat, local files]

Please acknowledge receipt of this notice by {{acknowledgment_deadline}}.

Contact {{legal_contact}} with any questions.
```